**Design note: a concurrent event logger on the Anthropic Python SDK**

*Goal.* The service sends many requests to `claude-opus-5-6` through the Claude API and records the type of every streamed event. It has no use for the assembled replies.

*Client.* We use `AsyncAnthropic`, the SDK's asynchronous client. Calls such as `client.messages.create` are awaited inside an `async def main()`, and `asyncio.run(main())` starts the program.

*HTTP backend.* Left alone, the SDK sends requests with `httpx2`. It also accepts `aiohttp` as a backend for better concurrency and async performance, so we install it with `pip install "anthropic[aiohttp]"` and pass `DefaultAioHttpClient()` as `http_client`.

*Streaming style.* Adding `stream=True` to `create` makes the response arrive as Server-Sent Events (SSE). The return value is only an iterable of those events. We prefer it to the `client.messages.stream(...)` helper because it skips building a final message object and therefore consumes less memory.

```python
import asyncio
from anthropic import AsyncAnthropic, DefaultAioHttpClient


async def main() -> None:
    async with AsyncAnthropic(http_client=DefaultAioHttpClient()) as client:
        stream = await client.messages.create(
            max_tokens=1024,
            messages=[{"role": "user", "content": "Hello, Claude"}],
            model="claude-opus-5-6",
            stream=True,
        )
        async for event in stream:
            print(event.type)


asyncio.run(main())
```

*Synchronous variant.* A blocking test script can use `Anthropic()` with the same arguments, dropping `await` and looping with a plain `for event in stream`.

*When to revisit.* Should we later need accumulated text or the whole message, we switch to `client.messages.stream(...)`.